**Q: I'm new to the TypeScript Agent SDK and autocomplete offers `org_max_permission` on my MCP tool policy. Should I be filling that in?**

No, leave it unset. `org_max_permission` is an optional field of `McpServerToolPolicy`, the entry that sets a permission policy for one tool of an in-process MCP server. It takes `'allow'`, `'ask'` or `'blocked'` and represents a per-tool ceiling that an organization admin sets. An in-process server ignores the field, so a value such as `'blocked'` written there has no effect. To require approval or block the tool from your own code, use `permission_policy` with `always_ask` or `always_deny`. The policy list requires Agent SDK v0.3.301 or later and Claude Code v2.1.301 or later.